**Last year we swapped the encryption key on our self-hosted Claude Managed Agents server after a suspected leak. I thought that closed the matter, so why is a colleague adding a signing key step to the upgrade plan?**

Your colleague has it right. A deployment whose encryption key was ever rotated because it might have leaked should also have its signing key replaced, and the upgrade is when that happens.

Order matters. Take the database backup first and make sure it finished without errors. Replace the signing key next. Only then start the new release, with `helm upgrade` on Kubernetes or by switching stacks on Docker Compose.

The trigger for this step is specific: a past rotation prompted by a possible leak, no matter how long ago.